Picking a winner from a product comparison leaves one question open: where does it cost the least today? Visiting each store's site by hand is not necessary. The check across several retailers for the lowest current price can be handed to Claude in Chrome, Anthropic's browser extension for paid plans, as a follow-up in the conversation where the products were compared.